**To let Claude Tag reach a host, do I need to permit it in the connector, the domain list and the environment, all three?**

One is enough. Agent Proxy, the network boundary around Claude Tag's sandbox, checks the destination of each outbound request it receives against three allow layers:

- a credential's rule, meaning its allowed websites
- allowed domain entries
- the environment's network access setting

The request goes through when any single layer allows it and no blocked domain stops it. A host that none of the three allows is blocked. Two caveats apply. GitHub API requests and git operations aren't checked against these layers. Also, if a domain entry allows only some methods or paths on a named domain, the environment's setting stops applying to the requests Agent Proxy receives for that domain.